**Troubleshooting: a team rarely discloses its AI use**

**Symptom.** Deliverables arrive with no AI diligence statement, the short acknowledgment of what an AI tool such as Claude did, what the author did, and how the result was verified. Some people have given up AI tools, while others seem to use them without saying so.

**Likely cause.** Disclosure feels risky. When that is the case, people either abandon AI or stop being honest about using it, and both results are worse than open use. Diligence statements depend on people feeling safe enough to write them. Look for three common sources of risk:

- Policies on AI use are unclear.
- Colleagues judge those who disclose.
- Authors fear that disclosure lowers the perceived value of their work.

**Fix 1: build disclosure into the routine.** Put diligence statements into the organization's templates and workflows so that they are not an afterthought.

**Fix 2: give recognition.** Celebrate a thorough disclosure in the same way you would celebrate a thorough methods section in a research paper.

**Fix 3: do not wait for a formal policy.** An organization with no policy on AI disclosure gives individuals a good reason to start writing statements now. Doing so sets a personal standard of transparency, and that practice can inform the policy when one is written. Anyone who starts should share the approach with their manager or team, since early adopters often end up shaping the norms.